**Q: The MCP server I want Claude to call needs a login. Where do the credentials go, and do I need them for open servers too?**

The beta MCP connector in the Claude Messages API supports OAuth Bearer tokens for authenticated Model Context Protocol (MCP) servers. Put the token in `authorization_token`, a string field on that server's entry in the `mcp_servers` array:

```json
{
  "type": "url",
  "url": "https://example-server.modelcontextprotocol.io/sse",
  "name": "example-mcp",
  "authorization_token": "YOUR_TOKEN"
}
```

The field is optional. Include it when the MCP server requires an OAuth authorization token, and leave it out when the server doesn't. Only `type`, `url` and `name` are required on every entry.